**Directing an agent's model traffic to a named geography**

Where an agent's model requests get served is configurable in Claude Managed Agents, provided the chosen model supports geographic inference pinning; with any other model the attempt ends in a 400. The choice is between `"us"` and `"global"`. To make it, write the agent's `model` field as an object and add the value beside `id`:

```json
{"id": "claude-opus-5-6", "inference_geo": "global"}
```

The key that holds the choice is `inference_geo`, and the value it stores is called the agent's pin.